**Claude Tag in Slack: general availability**

Claude Tag in Slack moved from beta to generally available, according to the Claude Code 2.1.345 release notes of December 10, 2026. The new status covered two plans, Team and Enterprise. No other plan was named in the announcement, and until that change the Slack product had been offered as a beta.